Grace volunteers as webmaster for a neighborhood choir. The site is plain HTML, she has no build tools, and she wants members to join rehearsals on a full-page Zoom screen. She needs to know which files to load.

The Meeting SDK web reference in the Zoom plugin for Claude gives a CDN setup for Client View, the full-page option of the Zoom Meeting SDK for Web. All scripts come from `https://source.zoom.us/3.1.6/`. Five vendor libraries under `lib/vendor/` are listed first, followed by the meeting script:

```html
<script src="https://source.zoom.us/3.1.6/lib/vendor/react.min.js"></script>
<script src="https://source.zoom.us/3.1.6/lib/vendor/react-dom.min.js"></script>
<script src="https://source.zoom.us/3.1.6/lib/vendor/redux.min.js"></script>
<script src="https://source.zoom.us/3.1.6/lib/vendor/redux-thunk.min.js"></script>
<script src="https://source.zoom.us/3.1.6/lib/vendor/lodash.min.js"></script>
<script src="https://source.zoom.us/3.1.6/zoom-meeting-3.1.6.min.js"></script>
```

Grace copies the six tags in that order. This route provides `ZoomMtg`, the Client View object, and it suits simple sites like hers.